Four environment variable names turn up when configuring the sample CRM app that Zoom publishes: `ZOOM_CLIENT_ID` and `ZOOM_CLIENT_SECRET`, plus `NEXTAUTH_URL` and `NEXTAUTH_SECRET`. The same app authenticates users with Zoom OAuth and handles tokens on the server with `next-auth` callbacks. This list of keys was recorded by the Zoom plugin for Claude, whose phone skill reviews Zoom's CRM-Sample repository in a reference file named `crm-sample-validation.md`.